An agency builds customer chat tools for clients on different clouds. Its admin panel has two hand-maintained dropdowns of models that can decide for themselves when to reason, one for Claude Models on Google Cloud (Google managed) and one for Microsoft Foundry (hosted on Anthropic). They keep drifting apart.

One shared list is enough. Adaptive thinking, where Claude determines per request whether and how long to think, is available through the Messages API on the same 17 models on both platforms:

- Claude Fable 5.2, 5.1, 5
- Claude Mythos 5.2, 5.1, 5
- Claude Opus 5.6, 5.5, 5, 4.8, 4.7, 4.6
- Claude Sonnet 5.6, 5.5, 5, 4.6
- Claude Haiku 5.5

Requests set `thinking` to `{"type": "adaptive"}`. Microsoft Foundry (hosted on Azure) needs its own dropdown, because its list has only seven models.